**What is the number in `messages.4.output_config` telling me?**

*Pasted from a log, with a plea:* Claude on Amazon Bedrock InvokeModel returns a 400 with `messages.4.output_config: Extra inputs are not permitted`. Is 4 an error code?

**Answer:** It's a position. The error has the form `messages.N.output_config: Extra inputs are not permitted`, and `N` is the index of the `role: "system"` message in your `messages` array. If that message sets `output_config.effort`, you're using per-message effort, a beta feature that changes effort mid-conversation.

Per-message effort has two requirements, and missing either one can produce this 400:

1. The request sends the `mid-conversation-output-config-2026-07-01` beta.
2. The model supports per-message effort on the `bedrock-runtime` endpoint.

Verify both, since the same message can appear in each case.